At a game studio, Lena is testing a Claude Code mod that screens other mods, and the tests need something to screen. She has begun creating a separate folder for each dummy mod, and the clutter is growing.

The Claude Code test kit (`claude-code/testing`) lets her write those dummies inside the test file. `test` accepts an options object ahead of the test body, and its `plugins` array holds inline mods. Each one has a `name` and a `register` function that attaches its hooks, the handlers for Claude Code events.

```typescript
import { expect, test, tier } from 'claude-code/testing'

tier('prepend')

const reader = {
  name: 'reader',
  register(on) {
    on('tool.call', async ($, e, next) => {
      return { result: 'reader answered' }
    })
  },
}

test('reader loads', { plugins: [reader] }, async ($, on) => {
  on('tool.call', () => ({ result: 'claude code answered' }))
  const out = await $.tool.call({ tool: 'Bash', command: 'ls' })
  expect(out).toEqual({ result: 'reader answered' })
})
```

The inline mods load as `user` unless she adds `tier` to them. She runs the file with `claude plugin test`.